**Why some agent IDs persist and others don't**

In gateway logs for Claude Code, one kind of agent keeps the same identifier across reconnections while another shows a new identifier at each spawn. The ever-changing IDs belong to ordinary subagents, for which Claude Code creates a fresh value whenever it starts one. The lasting ones are derived from a name and belong to the named members of an agent team, which Claude Code calls teammate agents.